**Decision guide: choosing a skill from Automations.app's Search Console Skills plugin**

The Claude marketplace listing for Search Console Skills - Automations.app presents 12 advanced skills for Search Console SEO (search engine optimization) operations. By the listing's account they cover content decay, search demand, CTR (click-through rate) experiments, competing URLs, localization, brand strategy, migrations, structured data and decision logs. This guide matches three situations to three of the skills.

**Content that used to perform well needs sorting.** Choose `sc-content-decay-portfolio`. It builds a queue for previously strong content with three options, which are refresh, maintain or investigate. The queue rests on longitudinal Search Console evidence (evidence followed over time) together with editorial context.

**Several URLs overlap and an editorial decision is due.** The matching skill is `sc-competing-url-treatment`. After evaluating the overlapping URL evidence, it designs a reversible editorial treatment decision. Cannibalization, where pages on one site compete against each other in search, is not assumed, and pages are not consolidated automatically.

**An organic-search growth strategy has to be chosen.** For this, `sc-brand-portfolio-strategy` assesses three query cohorts, or groups of search queries: brand, non-brand and ambiguous. It supports the choice of strategy without claiming hidden queries or incremental lift.

Each skill works at a different level. The decay skill looks at formerly strong content, the competing-URL skill at URLs that overlap, and the brand skill at cohorts of queries.